Before /termination-review reaches a conclusion, each termination memo is checked against a list of high-risk flags. That list is gathered during setup of the employment-legal plugin, part of Anthropic's claude-for-legal repository, when the cold-start interview asks, "What makes a termination scary?" The prompts it offers are a recent harassment, discrimination or whistleblower complaint, an employee recently back from protected leave, protected class paired with thin documentation, and any other pattern that has bitten the user in the past.